On Friday afternoon, Keiko, a curriculum designer, requested her claude.ai data so that she could load it into Claude Desktop on third-party (3P). An email titled "Your data is ready for download" arrived that evening. She planned to deal with it on Monday.

That plan is too slow. After someone clicks **Export** under **Settings > Privacy > Export data** on claude.ai, claude.ai emails a download link once the export is ready, and the link expires 24 hours later. Keiko should click **Download data** in the email within that window and save the `.zip` file. She can then open the **Import from Claude** wizard in Claude Desktop and pick the file with **Choose file…**. The other route in step 1, **Sign in to claude.ai…**, has the wizard request and download the export itself.